**Who runs the MCP auth interest group? All Anthropic people, I assume?**

No, the facilitators come from three different organizations. The Model Context Protocol (MCP) Authorization Interest Group has three facilitators, each serving the initial term:

- Aaron Parecki of Okta, GitHub handle `@aaronpk`
- Darin McAdams of Amazon, GitHub handle `@D-McAdams`
- Paul Carleton of Anthropic, GitHub handle `@pcarleton`

So only one of the three, Paul Carleton, is from Anthropic. In practice you will meet the facilitators around the biweekly Auth IG Call: one of them opens the agenda thread in the `#auth-ig` Discord channel before each call, and the facilitators agree the agenda and assign the time slots.